P-384 readiness testing for the Claude API consists of one request to `https://code.claude.com/docs`, a URL that uses P-384. Send it with the same client, the same proxy, and the same TLS settings that carry Claude traffic. If the handshake fails and requests travel through a proxy or gateway, enable either TLS 1.3 (recommended) or the `secp384r1` curve, and apply it to that proxy's or gateway's outgoing connections. Leave existing TLS versions and curves enabled, as turning them off can break connections.